Sessions arrived on the new computer, yet memory, skills, and project files did not. In Claude Desktop for Claude for Government, recovering them requires still having the zip file and importing it again with **Import as my own**. Removing the earlier import, listed as **Claude Desktop export**, beforehand avoids duplicates, but it erases whatever you added to those sessions in the meantime. Leaving it in place still delivers the missing data, though conversations or projects from the web app import can show up twice. The likely cause is having clicked **Import sessions only** when asked whether the file was your own export.